**`x-should-retry`: `true` or `false` (Anthropic Python SDK)**

`x-should-retry` is a header that a Claude API response may carry, with the value `true` or `false`. The Anthropic Python SDK checks it when deciding whether to retry a request. If the header is present, the SDK follows it and sets the HTTP status aside for that decision. If it is absent, the status decides, and the statuses retried by default are 408, 409, 429 and 5xx.